Printing a customer comment's category, confidence score, tags and sentiment from a Python script takes one request to `claude-opus-5-6` on the Claude API. A Pydantic class lists the four fields, the request passes that class as `output_format` with `max_tokens` set to 1024, and the last line prints the result.

```python
from pydantic import BaseModel

client = Anthropic()


class Classification(BaseModel):
    category: str
    confidence: float
    tags: list[str]
    sentiment: str


feedback_text = "Setup was easy, but the manual is confusing."
response = client.messages.parse(
    model="claude-opus-5-6",
    max_tokens=1024,
    output_format=Classification,
    messages=[{"role": "user", "content": f"Classify this feedback: {feedback_text}"}],
)

print(response.parsed_output)
```

This is structured outputs, requested through the Python SDK's `client.messages.parse()`.